Telling Claude to "remember this" about a financial account number won't result in a saved entry, and Claude will let you know it can't store it. The same holds for a government ID number, criminal history or immigration status. A direct request doesn't override the rule in the Claude apps: these belong to the information that Claude's memory never saves, whatever you ask, and Claude says so rather than keeping the item.